**`try`/`catch` around the first `$` call: testing a refusal in Claude Code**

A `try`/`catch` block is how a TypeScript test captures a refusal by a Claude Code policy mod, a mod listed in `prependPlugins` that can stop others before they load. Wrap the first call on `$`, where the kit loads the mods, save `error.message`, and match it. Here `runner` is an inline mod that calls `$.process.run`, and `acme-guard` is the policy mod, loaded with `tier('prepend')`. The regex accepts both the v2.1.326-and-later wording and the earlier one.

```typescript
test('refuses a mod that starts a process', { plugins: [runner] }, async ($, on) => {
  on('tool.call', () => ({ result: 'claude code answered' }))
  let message = ''
  try {
    await $.tool.call({ tool: 'Bash', command: 'ls' })
  } catch (error) {
    message = error.message
  }
  expect(message).toMatch(/^runner: (hooks module left out|refused) by acme-guard/)
})
```